**Q: I just started signing up for Claude with my work address and it's offering to let me join my company. What happens if I say yes, and can I use Claude while I wait?**

Your email matches a Team or Enterprise organization that is discoverable, meaning it can be found during signup. You can join it or continue with a personal account.

What happens next depends on the organization's approval mode. With instant approval, you're added right away. If the organization requires admin approval, a request goes to the admin. In that case you can continue with a personal account until the request is approved or denied, but only as long as the "Restrict organization creation" setting is disabled.